A partner at a strategy practice wants to picture how peer agents could study a client's rivals without repeating one another's work. Anthropic's "Building Effective AI Agents" guide illustrates collaborative multi-agent systems with a hypothetical consulting firm doing competitive intelligence gathering.

In the example, the client request is placed in a queue. Pricing, product, marketing, financial, social media and strategic intelligence agents establish communication channels and divide monitoring responsibilities to avoid duplication. They share findings in real time: pricing agents alert product agents about feature-price correlations, marketing agents share campaign data with financial agents, and social media agents provide sentiment insights to strategic agents. All agents then cross-reference discoveries to identify contradictions and validate findings. After they synthesize the insights collectively, a report agent develops the competitive landscape analysis, and the final report goes to the client.